A question about events from spring 2026 falls within the period that Claude Fable 5.2 and Claude Haiku 5.5 (Jun 2026) and Claude Opus 5.6 and Claude Sonnet 5.6 (Oct 2026) cover most extensively and reliably, as marked by their reliable knowledge cutoffs. It falls after both the training data cutoff and the reliable knowledge cutoff of another model, each set at Jan 2026. That model is Claude Mythos 5.